A small design agency lets its developers connect Claude Code to whatever tools they like. Its part-time administrator, Ruth, has one complaint: a particular server has caused trouble twice, and she wants it gone without curating a full approved list.

The denylist only pattern covers this. Ruth adds the server to `deniedMcpServers`, the Claude Code setting for blocking known-bad MCP servers. She doesn't need an allowlist or a fixed server set for this pattern.

If she later decides on no restrictions at all, so that users can add anything, she deploys no managed MCP configuration. There is one more condition for organizations that use the Enterprise Admin Console: the **Allow local MCP servers** switch there needs to stay on.